**Q: I've heard you're meant to treat Claude Fable 5 more like a coworker than a tool you supervise step by step. Is that actually Anthropic's advice?**

Yes, that is the comparison Anthropic draws. Its article "Working with Claude Fable 5 in Claude Cowork," dated July 16, 2026, says that working with the model resembles working with a highly capable colleague. You explain the situation, agree on what a strong final result looks like, and let your colleague work. Anthropic also describes how this shifts your time with Claude Fable 5: less of it goes to checking each step, so more of it can go to deciding what the work should be.